**MCP bundles in project-scope plugins**

An MCP bundle is a `.mcpb` or `.dxt` file. When a project-scope Claude Code plugin (one checked into a repository) declares an MCP server as a bundle, Claude Code skips that server. It also skips servers the plugin declares from a file located outside the plugin directory. For a repository plugin, declare MCP servers inline or in a `.mcp.json` inside the plugin directory; those servers then go through per-server approval.